**The compiler prompt and its contents**

The compiler prompt in the Claude Cookbook guide "Content policy enforcement with Claude" is what asks Claude to turn a written policy into a JSON ruleset. It carries three things. The first is the extraction schema, which defines the fields extracted from content. The second is the context schema, which defines placement facts such as `country`, `state`, `channel` and `advertiser_tier`. The third is the rule-format spec, which comes with six compilation rules.